A member who wants to check which connections and allowed domains Claude Tag has in a Slack channel can look them up on the channel's Configure page on claude.ai, though both lists are view-only for members there. Plugins work differently: members can see the channel's plugins and add more, provided no admin has limited editing to admins. All of this is on the **Tools and access** tab, with plugins handled in its **Plugins** card.